**Q: Which admin toggle lets Claude open a URL or click around my screen again? Those stopped working after we applied the HIPAA configuration on Claude Enterprise.**

No setting turns them back on. While the HIPAA configuration is applied (the setting that places Claude Code and Cowork sessions on a member's own computer, called local mode, under the Business Associate Agreement), these features are not available:

- Web fetch, where Claude retrieves a URL
- Computer use, where Claude controls the screen
- The built-in browser in Cowork and in the Code tab of Claude Desktop
- Screenshot capture into Cowork
- Developer mode in Claude Desktop

One related tool keeps working. The Preview pane in the Code tab still opens local development servers, even though the built-in browser is unavailable.